**Running a workshop agent**

To start an agent that was written up with the `extend/_template` README in anthropics/agent-sdk-workshop, a participant types one shell command and substitutes the agent's name for the placeholder in angle brackets. The command calls `./workshop` with the `breakout` argument followed by that name:

```bash
./workshop breakout <name>
```

This single line is all that the template lists in its "How to run" part.